The example response of `GET /v1/deployments` in the Claude API's Managed Agents beta describes each listed item in groups of fields. Labels come from `name`, `description` and `metadata`. The agent is in `agent` (`id`, `type`, `version`), next to `environment_id`, `vault_ids`, `resources` and `async_tools`. The remaining configuration sits in `initial_events`, `schedule` and `budget`. State and times appear in `status`, `paused_reason`, `archived_at`, `created_at` and `updated_at`. An item of this shape, with a `depl_` ID and `type: "deployment"`, is a deployment object.

```json
{
  "id": "depl_011CZkZcDH3vPqd7xnEfwTai",
  "type": "deployment",
  "async_tools": {"type": "disabled"},
  "vault_ids": ["vlt_011CZkZDLs7fYzm1hXNPeRjv"],
  "paused_reason": null,
  "archived_at": null
}
```